Bloomberg Terminal, SEC EDGAR filings and other institutional sources are the fallback, not the first choice, when Claude gathers numbers for a peer comparison under one of Anthropic's financial skills. First place goes to three MCP data sources, from S&P Kensho, FactSet and Daloopa. When these are available, all financial and trading information is meant to come from them alone, and web search is ruled out. This hierarchy opens the comps-analysis skill in the anthropics/financial-services repository.